**The `base64` document source**

`initial_events.user_message.content.document.source.base64` is one of four document sources in the Anthropic Terraform provider's `anthropic_beta_deployment` data source, alongside `file`, `text` and `url`. It holds two read-only strings. `data` is the base64-encoded document data, and `media_type` is the MIME type of the document, for example "application/pdf".

```text
initial_events.user_message.content.document.source.base64.data         (String)
initial_events.user_message.content.document.source.base64.media_type   (String)
```